# Field guide to three HTTP headers the Anthropic Python SDK handles for you

Most Python code that calls the Claude API never touches HTTP headers, yet three of them shape what the Anthropic Python SDK does. One travels with the request, and two arrive with the response.

## `anthropic-version` (request)

The SDK fills in this header automatically. Its value is the API version that belongs to the major version of the installed SDK. A developer who needs a different value has two places to set it:

```python
from anthropic import Anthropic

# Every request made by this client
client = Anthropic(
    default_headers={"anthropic-version": "My-Custom-Value"},
)

# One call only
client.messages.with_raw_response.create(
    max_tokens=1024,
    messages=[{"role": "user", "content": "Hello, Claude"}],
    model="claude-opus-5-6",
    extra_headers={"anthropic-version": "My-Custom-Value"},
)
```

Both forms carry the same warning: overriding default headers might produce incorrect types and other unexpected or undefined behavior in the SDK.

## `x-should-retry` (response)

This header holds `true` or `false` and answers the question of whether to try again. Without it, the SDK decides from the failure itself: it retries connection errors, timeouts, 408 Request Timeout, 409 Conflict, 429 Too Many Requests and 5xx server errors. When the header is present, the SDK obeys it instead of the status code.

## `retry-after` (response)

This header answers the question of when to try again. The SDK pauses for the time the header states. If no such time is given, the pause is a short exponential backoff.

## The limit on attempts

How many retries can happen is a client setting rather than a header. `max_retries` is 2 by default, which makes three attempts in all, and `Anthropic(max_retries=0)` turns retries off.